**A shell script and a Rust service both outgrow their context**

Two programs talk to the Claude API: a script built on the CLI and a service built on the Rust SDK. Neither can have the client summarize its history, since that beta capability depends on a tool runner that both lack. The script can rely on Anthropic's servers, with nothing to integrate on the SDK side, through server-side compaction. The Rust service should use server-side compaction at a token threshold.